**If we put an EDR sensor in the Claude Cowork VM, can it read what people ask Claude? And does that data pass through Anthropic?**

The endpoint detection and response (EDR) sensor can see activity and content inside the local Cowork virtual machine (VM), and that can include prompts, files, and Claude's responses. The data goes to your EDR vendor. Anthropic neither receives nor controls it, and the vendor isn't handling it on Anthropic's behalf. This holds for the EDR integration in Claude Desktop, available in beta for Team and Enterprise plans.